A freight-tracking company runs backends in Go, Java, PHP and Rust, and each team has an agent that summarizes shipments on a timer. Management drops the per-job spending limits, and the Go engineer asks how to send an explicit null from a typed client.

In Claude Managed Agents (beta), a scheduled deployment's `budget` caps each session it starts, and `"budget": null` removes that cap. These four SDKs each express it their own way:

- Go: `Budget: param.NullStruct[anthropic.BetaManagedAgentsBudgetLimitParam]()`
- Java: `.budget(Optional.empty())`
- PHP: `requestOptions: ['extraBodyParams' => ['budget' => null]]`
- Rust: `.budget(Nullable::Null)`

Each team puts its line into the request that updates the deployment. The removal affects runs started afterward, while sessions already running keep their original cap. Should the limits be wanted back, a deployment can be given a budget again, which is not the case for a session.